A map or video player from a public website can appear inside the widget that a remote managed server returns, starting with Claude Desktop on 3P 20.10192.0. Two conditions apply to such an MCP App: it must give the website's full host name, and a non-object entry in `allowedEgressHosts` must cover the host. With `allowedEgressHosts` unset, no website is shown. Adding a host has a side effect, since Web Fetch and Claude's shell commands gain access to it as well. HIPAA-ready organizations on the Enterprise Admin Console don't get embedded websites.